Consuming Claude Managed Agents events one at a time in Go follows an iterator shape: advance, fetch the current item, repeat, then look for an error after leaving the loop. In the Anthropic Go SDK's beta sessions API those steps are `stream.Next()` as the `for` condition, `stream.Current()` in the body, and `stream.Err()` below the closing brace. A helper that you write to receive each item takes the type `anthropic.BetaManagedAgentsStreamSessionEventsUnion`.

```go
handle := func(e anthropic.BetaManagedAgentsStreamSessionEventsUnion) {
    fmt.Println(e.ID)
}
for stream.Next() {
    handle(stream.Current())
}
if err := stream.Err(); err != nil {
    panic(err)
}
```

Here `stream` comes from `client.Beta.Sessions.Events.StreamEvents`.